**Do I really need a workspace ID for Claude Code on Google Cloud?**

*Someone told me it's optional in recent versions. We're on Claude Models on Google Cloud (Anthropic managed).*

That's only partly right. `ANTHROPIC_GOOGLE_CLOUD_WORKSPACE_ID`, the environment variable holding the workspace ID for Claude Models on Google Cloud (Anthropic managed), is required unless two conditions both hold: Claude Code is v2.1.307 or later, and `ANTHROPIC_GOOGLE_CLOUD_BASE_URL` is set. That second variable overrides the endpoint URL, for example when routing through an LLM gateway.

A recent version alone doesn't exempt you, and neither does a base URL override on a version before v2.1.307. In either case, supply the ID:

```bash
export ANTHROPIC_GOOGLE_CLOUD_WORKSPACE_ID="<workspace-id>"
claude
```

Don't confuse it with `ANTHROPIC_WORKSPACE_ID`, which is the workspace ID for workload identity federation.